**Q: I was planning to use prompt caching as a place to park reference material for days and pull it up occasionally. Good fit?**

No, it is not meant for long-term storage. The Claude API prompt cache lasts 5 minutes by default, refreshed each time the cached content is used, and the longer option is 1 hour at additional cost. Those lifetimes suit applications that call the API relatively frequently, so material touched once every few days would expire between uses.

Prompt caching is most effective when tool schemas are consistent across requests, when system prompts are stable, and when the application makes multiple requests with similar context. If your workload looks like that, repeated identical content makes your requests faster and cheaper.